**`ISSUER` and `METADATA_URL` in the MCP authorization examples**

`ISSUER` and `METADATA_URL` are two values that you change before running a Model Context Protocol (MCP) authorization example server for protocol version 2026-07-28. The authorization server is the service that authenticates users and issues tokens. `ISSUER` takes the exact `issuer` value found in that server's metadata, and `METADATA_URL` takes the address where the metadata is published. The C# example names the same pair `issuer` and `metadataUrl`. The TypeScript placeholders are:

```typescript
const ISSUER = "https://auth.example.com";
const METADATA_URL =
  "https://auth.example.com/.well-known/oauth-authorization-server";
```